**For environment variable secrets in a Claude vault, which details can I inspect in the API response? I'd like to check what I configured.**

For a credential with `auth.type` set to `"environment_variable"`, the Managed Agents beta returns four fields in `auth`:

- `type`: the value `"environment_variable"`.
- `secret_name`: the name of the environment variable.
- `networking`: the outbound hosts that the secret value is substituted on.
- `injection_location`: where in the outbound request the secret value is substituted.

That is enough to verify the variable's name, its destinations and its placement. The value can't be checked this way. `secret_value`, which you supply to `POST /v1/vaults/{vault_id}/credentials`, is write-only and is never returned in a response.